One Claude Managed Agent can carry Anthropic's built-in tools and your own custom tools together, because both are entries in the same `tools` list of the beta call `client.beta.agents.create`. In this Python example, the built-in set is switched on with `"enabled": True` and given the `always_allow` permission policy inside `default_config`. The entry's type string is `agent_toolset_20260401`.

```python
tools = [
    {
        "type": "agent_toolset_20260401",
        "default_config": {"enabled": True, "permission_policy": {"type": "always_allow"}},
    },
    {
        "type": "custom",
        "name": "find_notes",
        "description": "Return stored notes, optionally filtered by tag.",
        "input_schema": {
            "type": "object",
            "properties": {"tag": {"type": "string", "description": "optional tag filter"}},
            "required": [],
        },
    },
]
```